Logging a glass of water is the example given for a widget's main action, which iPhone and iPad users gained three ways to run: from Control Center, from a Lock Screen button, or from the Action button. The same announcement said that a widget made by Claude could be added to the Lock Screen on those devices. Both additions came in the December 21 update to the Claude changelog's December 14, 2026, entry on Home Screen widgets.